The partnership between Anthropic and Teach For America, which produced the Claude Academy course AI Fluency for K-12 Educators, reflects a commitment that both organizations share. They want to expand AI Fluency and to empower educators to use AI effectively, efficiently, ethically, and safely in their teaching practice.